**Q: Planning question. We call the Messages API directly and never adopted Managed Agents. Is setting up an MCP tunnel on Claude Platform pointless for us?**

No. An upstream MCP server, meaning your own server that sits behind the tunnel, attaches to a Messages API request or to a Managed Agent. Either one works.

The address format is the same for both: `https://<route>.<your-tunnel-domain>/<path>`. When you deploy with Anthropic's Helm chart, `<route>` is one of the keys in `gateway.config.routes`, and `<path>` is wherever your server listens. Anthropic's sample server, for instance, is reached at `https://echo.<your-tunnel-domain>/mcp`.

One condition affects your schedule: MCP tunnels on Claude Platform are a research preview, so request access first at https://claude.com/form/mcp-tunnels.